A video transcoding service uses an agent to run batch scripts over uploaded clips. Its developer gathers normal output and error output separately and glues the errors on at the end, so nobody can tell which clip a failure belongs to.

With Claude's bash tool (`bash_20250124`), the application returns stdout and stderr together in a `tool_result` block. Anthropic's Python example session merges the two streams when it launches the shell, by setting `stderr=subprocess.STDOUT`:

```python
import subprocess

process = subprocess.Popen(
    ["/bin/bash"],
    stdin=subprocess.PIPE,
    stdout=subprocess.PIPE,
    stderr=subprocess.STDOUT,
    text=True,
)
```

Errors and regular lines are now interleaved in order on one stream. An error message sits at the point in the output where it happened, and reading `process.stdout` captures both kinds of text.